**Q: Designing a spreadsheet for our Claude Console key inventory. What does the Admin API tell me about each key's lifetime, identity and reach?**

Three fields cover that, and every API key in a Claude Admin API response includes them:

| Field | Meaning |
| --- | --- |
| `expires_at` | When the key expires |
| `principal` | The identity the key acts as |
| `scope` | Where the key can work: one workspace or the organization |

Plan for `null` values. An `expires_at` of `null` marks a key that has no expiration, so label that cell "no expiration" instead of treating it as missing data. A `principal` of `null` marks a workspace key.

In the Python SDK:

```python
client = anthropic.Anthropic()

for api_key in client.organization.api_keys.list(limit=10):
    print(api_key.id, api_key.expires_at, api_key.principal, api_key.scope)
```